While building a tutoring agent, Lena breaks her custom prompt into four pieces. She starts appending newlines to each piece so they won't run together, and she wonders whether Claude will read the odd separator value sitting in the middle of her list.

Neither concern needs handling in the TypeScript Claude Agent SDK. Her array-form `systemPrompt` uses `SYSTEM_PROMPT_DYNAMIC_BOUNDARY` to divide static text from per-request text for caching:

```typescript
systemPrompt: [teachingStyle, gradingRules, SYSTEM_PROMPT_DYNAMIC_BOUNDARY, studentLevel, currentLesson]
```

On each side of the marker, the SDK joins the strings with a blank line between them, so `teachingStyle` and `gradingRules` arrive as separate paragraphs of one block. It also removes the marker, whose text never reaches Claude. The array form is unavailable in Python. It needs Claude Code v2.1.334 or later outside the Claude API and Claude Platform on AWS, or when pre-release capabilities are off.